An app that streams Claude's replies to its users also has to cope with errors, retry requests, set timeouts and manage its connections. Its developer may want type-safe requests and responses as well, along with help on authentication and request formatting. Every one of these items is offered for the Claude API by Anthropic's official SDKs.